**Is there a way to check a sketchy link or an unknown number without leaving Claude?**

Yes. The Claude marketplace lists a Malwarebytes plugin under the tagline "Check links, phones, and emails for scams." With it, you can verify four kinds of things directly from Claude: links, emails, phone numbers and domains. The checks are made against Malwarebytes threat intelligence. To get started, use the "Add to Claude" button on the Malwarebytes page in the Claude marketplace.